A consultant, Ravindra, starts many Claude Code cloud sessions each week. He asks Claude to send a question to one he opened long ago, calling it by name, and Claude can't find it, although his recent sessions show up and his current session is connected to Remote Control.

The likely cause is how cross-session messaging builds its list. Claude Code reads the lists of cloud sessions and other-machine sessions newest first, and it stops after a bounded number of pages. An older session that fell past those pages is missing, so Claude can't message it by name.

Ravindra types `/list-agents` to see which sessions were found. The command works, which tells him messaging is on, and the old session is absent while newer ones are listed.